`inferenceGatewayAutoModeServerChecks` became on when unset in Claude Desktop v6.28899.2 (2026-11-19), a change marked as breaking. With it on, Gateway connections have the gateway's provider run Auto mode's safety check, and requests carry session details. If no result comes back, Code waits five minutes for someone to pick Continue and then ends the turn. A gateway that refuses these requests with a 401 or 404 fails the turn.